Several new hires at a software agency complain that the onboarding checklist shows their Claude course as unfinished, although they finished it. The checklist's author counted a course as done whenever a badge date was present.

Badges are the wrong signal for completion. Some Claude Academy courses have no badge, and a badge can be deleted or revoked. In the Admin API's list of enrollments, where each is one member's record in one course, a finished course has `status.type` equal to `completed`:

```json
"status": {
  "type": "completed",
  "completed_at": "2026-10-08T18:04:00Z"
}
```

The completed status also carries `completed_at`, which the checklist can display as the finish date. In the Python SDK the test is `enrollment.status.type == "completed"`. This endpoint for Anthropic's course site is open to Claude Enterprise organizations that don't have HIPAA readiness enabled.